**`secret` / `Secret`: a per-session credential on a work item**

A work item's `secret` field, spelled `Secret` in the C# and Go SDKs, holds a credential that Anthropic issues for a single session. It belongs to self-hosted sandboxes in Claude Managed Agents (beta, header `managed-agents-2026-04-01`), where work items are claimed from an environment's queue. An item can carry a secret, and when it does, the field serves two purposes. The worker running that session authenticates with it, and the worker must have it to mount memory stores.